The prospect-intake skill in Anthropic's Claude for Financial Advisors plugin tells Claude never to replace another prospect's files or those of an earlier intake. Its three outputs are normally named `prospect-summary.md`, `analyst-handoff.md` and `what-to-expect.md`. If any of those names is already in the working folder, Claude adds the first number that is free for all three before `.md`:

```
prospect-summary-2.md
analyst-handoff-2.md
what-to-expect-2.md
```

After `-2` comes `-3`. The numbered names are used from then on, including in the compliance review's files, such as `prospect-summary-2-compliance-redraft.md`.